**"Could not load the default credentials"**

"Could not load the default credentials" is an error that can stop Claude Code from reaching Claude on Google Cloud's Agent Platform (Google managed). Its fix is to set up Application Default Credentials, the Google Cloud credentials that Claude Code uses when it calls Claude. Run:

```bash
gcloud auth application-default login
```

This sign-in is separate from `gcloud auth login` and `gcloud init`, which are the gcloud CLI's own login.